The 00b judge-setup prompt in the Claude Code Migration Kit ends at a human checkpoint. Claude stops and shows the user the judge harness, the counts of portable and internal-bound tests, the adversarial reviewers' findings, and both validation runs: the clean pass on the original code and every caught mutation. Nothing in Step 1 starts until the user signs off that the judge is real. Since Step 6 runs this harness to call the migration done, it is kept under version control and kept running until the end.